**What do the findings from the PR Review Toolkit agents look like?**

According to its README, all six review agents in the PR Review Toolkit plugin (`pr-review-toolkit`, in Anthropic's `claude-plugins-official` repository) give structured, actionable output. Issues are identified clearly, with specific file and line references, an explanation of why each one is a problem, and suggestions for improvement. The findings are prioritized by severity, so the ordering tells you what matters most. This shared format applies whichever agent you run: comment-analyzer, pr-test-analyzer, silent-failure-hunter, type-design-analyzer, code-reviewer or code-simplifier.